The policy-monitor skill, in the privacy-legal plugin of Anthropic's claude-for-legal GitHub repository, directs Claude to state explicitly when a sweep cannot locate a sectoral notice, meaning the separate notice that a regime such as GLBA requires. Claude is told not to silently default to diffing only against the website privacy policy. The skill's instruction on this point is "Surface the gap loudly." Its illustration is a fintech data protection officer (DPO) left with an outdated regulator-facing notice and no warning because the sweep ignored GLBA.